How can a solar-installer proposal tool tell that retained data really lands in its own bucket before a client's sales reps start working?

For Enterprise Frontier Safeguards (EFS, beta) on Claude Models on Google Cloud (Google managed), the check is a trial run. The first request sent for the end customer should be a test, and real traffic waits until the bucket shows the result. A new file should be listed within a few minutes:

```bash
gcloud storage ls --long --recursive gs://YOUR_BUCKET_US/slab/
```

The test may instead fail with `storage_bucket_required`. Two things then need confirming: that the bucket saved for the request's region has the status `active`, and that EFS has been turned on for the Google Cloud project that calls Claude.